**How Advantage Solutions chose Claude**

Advantage Solutions, working with the AI transformation firm Tenex, chose Claude as one of the platforms to build around. Arman Hezarkhani, Managing Partner at Tenex, explained the choice in Anthropic's case study. He said that with its scale and reach, Advantage needed a platform with enterprise-grade power and reliability, and that Claude was "one of the leading models we could stand up quickly at their scale."